The `instructions` string in Claude API compaction, the server-side summarize-and-continue edit, supplies a custom summarization prompt. It replaces the default summarization prompt and is not appended to it. Whatever the default would have asked the summary to preserve is no longer requested unless the custom text asks for it, so write `instructions` to keep the task-critical state that the default prompt would have kept.